**Context rot inside a window that is large enough**

An agent's context window holds everything the model processes on a turn: the task prompt, its own text, its tool calls and the results those tools returned. When nothing is done to manage it, this material only accumulates. Context rot is the decline in a model's ability to recall information accurately as the number of tokens in the window grows.

The Claude Cookbook's context engineering notebook, published March 20, 2026, measured this accumulation with a baseline research agent that had no context management configured. The agent read eight review documents on model organisms and ended with 335,279 tokens of context according to API usage. It never reached a hard limit, because the run fit within a 1M-token window, the size that Claude Sonnet 4.6 and Claude Opus 4.6 both provide.

Fitting did not make the run efficient. By the final turns, every request carried hundreds of thousands of tokens of file contents, and most of that text came from documents the agent had already worked through and taken notes on.

Consider the first file it opened, `celegans_review.md`, read at turn 1. Nothing removed that document. At the end of the run it was still in the window, but it sat behind hundreds of thousands of tokens of later tool results, along with all of the agent's reasoning and notes. An early document in that position has to compete with everything else for the model's attention.

Context rot appears at exactly this point. A detail buried at that depth is technically present, yet recall of it degrades as the window fills, and this happens even in long runs that stay under 1M tokens.